Extraction first, cleanup second: that is how Anthropic's Python example readies a PDF sublease agreement for summarization by Claude. Text from all pages is combined with newline separators. Page numbers, meaning digits standing alone between newlines, are dropped next, and only after that is extra whitespace reduced to single spaces. The extraction library is `pypdf`, the cleanup uses `re.sub`, and the steps live in a function called `get_llm_text`.

```python
import re

import pypdf


def get_llm_text(pdf_file):
    reader = pypdf.PdfReader(pdf_file)
    text = "\n".join([page.extract_text() for page in reader.pages])

    # Remove page numbers
    text = re.sub(r"\n\s*\d+\s*\n", "\n", text)

    # Remove extra whitespace
    text = re.sub(r"\s+", " ", text)

    return text
```